**`BrowserCloseTabToolUseBlock`, `BrowserDoubleClickToolUseBlock` and related blocks**

`BrowserCloseTabToolUseBlock` and `BrowserDoubleClickToolUseBlock` are browser tool use blocks in the Claude Messages API, and they share one layout. Each has `type: "tool_use"`, an `id`, an `input`, a `name` such as "close_tab" or "double_click", `toolset_name: "browser"` and a `caller`. The `caller` is a `ToolUseCaller`, which says which party invoked the tool call: the model directly, or a server tool on its behalf. The `id` is a string that matches this pattern:

```
^[a-zA-Z0-9_-]+$
```